The sync job at a publishing house crashes whenever it meets a Slack channel missing from its configuration file. Its author believed that, with manual edits locked, only his code could add channels for Claude.

Claude Tag read-only mode does refuse setting a channel up in claude.ai's administrative settings. Three allowed actions can still set one up as a side effect, so that it appears in the channel list of the Claude Tag API (beta, Claude Enterprise organizations only):

* An editor uses Claude in the channel for the first time.
* Someone saves an allowed setting on the channel.
* Someone adds Claude to the channel in Slack, unless Claude is off there.

That last condition has an exception: a Slack Connect channel, shared with another organization, can be set up even where Claude is off. The job needs to handle unknown channels without failing.